A procurement manager at a logistics company has a purchase decision due and a stack of lengthy market reports she has not opened. All she needs from them is a short list of suppliers worth calling. Anthropic's October 28, 2026 article on IDC describes her situation as the traditional one: applying market research meant reading through long reports to reach answers such as a vendor shortlist or a competitive brief. For IDC customers, the IDC Quanta MCP connector for Claude changes the order of work. The connector is what links Claude to IDC Quanta, IDC's technology intelligence platform. She describes the market, strategy or purchase she is working on, and the connector returns finished analysis built on IDC's forecasts and data.